# Command guide: running `pnpm test:ecosystem` in the Anthropic TypeScript SDK repository

The ecosystem tests of the Anthropic SDK for TypeScript install a packed build of the SDK into small projects and run them. One script drives them all.

```sh
pnpm test:ecosystem
pnpm test:ecosystem node-ts-esm 'browser-*'
pnpm test:ecosystem --list
pnpm test:ecosystem --skip-build --skip-pack
pnpm test:ecosystem --node-versions 20,22,24
pnpm test:ecosystem --only node
```

**Running everything or a subset.** With no arguments, the script builds the SDK, packs it and runs every project. Names and globs narrow the run, as in the second line. `--list` prints the projects and their known failures.

**Reusing a build.** `--skip-build --skip-pack` uses the tarball already at `.pack/anthropic-ai-sdk.tgz`.

**Inspecting and speeding up a run.** Projects execute in temp copies placed beside a copy of `.pack/`, which stops anything from resolving through the repository's `node_modules`. Add `--keep` to retain those copies; a failed project's copy is retained either way. `--jobs N` runs projects in parallel.

**Covering several Node majors.** `--node-versions 20,22,24` runs each project whose `project.json` sets `perNodeVersion` once per listed, installed major, rather than once under the current `node`. Each major is found where actions/setup-node, nvm, fnm or volta install it, or in the bin directory named by `$ECOSYSTEM_NODE_<major>`.

**Splitting the suite.** `--only node` selects the projects that set `perNodeVersion`, and `--only non-node` selects the rest. The two groups do not overlap, and between them they include every project. CI uses this split in `.github/workflows/ecosystem-tests.yml`: one `--only node` job for each Node major, plus a single `--only non-node` job.